Which ARIA role a component has, how it responds to the keyboard, and what a screen reader announces for it are the three accessibility details recorded whether a component is being documented or newly designed. For an existing component the keyboard entry covers Tab, Enter and Escape behavior, and for a new one it lists the expected interactions. These entries appear in the document and extend templates of the design-system skill, part of Anthropic's Design plugin.